**Which CORS headers does my OTel collector need for Claude for M365?**

The add-in posts from the browser at `https://pivot.claude.ai`, so your custom OpenTelemetry collector endpoint has to handle two responses. On the `OPTIONS` preflight, return `Access-Control-Allow-Origin` covering that origin, and `Access-Control-Allow-Headers` covering `Content-Type` along with any headers you configured for the export, such as `Authorization`. With `Authorization` configured, the preflight response would include:

```
Access-Control-Allow-Origin: https://pivot.claude.ai
Access-Control-Allow-Headers: Content-Type, Authorization
```

A correct preflight isn't sufficient alone. The `POST` response must carry the same `Access-Control-Allow-Origin` header as well. Note that export headers reach every signed-in user's browser.